The reg-gap-analysis skill, from the privacy-legal plugin in Anthropic's claude-for-legal repository, names the citations most prone to fabrication when a privacy gap analysis relies on training knowledge instead of a research connector. According to the skill, these are new state-law effective dates, enforcement-begins dates, and article/section pinpoints. The warning appears in its example **Sources:** line for the reviewer note, which begins "not connected — cites from training knowledge" and ends by telling the reviewer to "spot-check those first".